**How to confirm that agent pods are cut off from the open internet**

The Kubernetes tier (Tier 3, one pod per session) of the Claude Agent SDK hosting cookbook in anthropics/claude-cookbooks puts an egress proxy and a NetworkPolicy around every agent pod. The reason is that the agent executes code that the model decides to run. With both pieces in place, an agent that has been prompt-injected still cannot reach arbitrary hosts, as long as the cluster's CNI (its container network plugin) enforces NetworkPolicy.

On a local `kind` cluster that condition needs help. Kind's default CNI, kindnet, does not enforce NetworkPolicy, so `kind-quickstart.sh` installs Calico. The cookbook says that enforcement is on by default on GKE, EKS, AKS or any Calico/Cilium cluster, and that the check below runs there unchanged.

1. Capture the name of one agent pod.
2. Open a connection from inside it to an outside host. The agent image is slim and ships without curl, so the test uses Python's socket module.

```bash
AGENT_POD=$(kubectl -n claude-agent get pods -l role=agent \
  -o jsonpath='{.items[0].metadata.name}')

kubectl -n claude-agent exec "$AGENT_POD" -- python3 -c \
  "import socket; socket.setdefaulttimeout(5); socket.create_connection(('example.com',443)); print('REACHED — policy NOT enforcing')"
```

A correct setup makes this command fail. Expect `OSError: [Errno 101] Network is unreachable`, or a timeout, together with a non-zero exit, because Calico drops the route to everything except the egress proxy.

The positive control is a curl request to the gateway, the service that routes each session to its pod. When that request returns model output, the path through the egress proxy is shown to be open.